Overfitting to tests and missed edge cases are problems worth a second opinion before committing code. Tasks with distinct phases (design, then implement, then test) benefit from focused attention at each stage, free of noisy context from the others. For both needs, pre-commit verification and sequential pipeline workflows with clear handoffs, Anthropic recommends Claude Code subagents, the isolated Claude instances that each work in their own context window.